After watching an Anthropic coding tool work directly on her repository, a freelance web developer asks what lets it carry a task through many steps when a plain API call gives her only one reply.

The tool is Claude Code, the agentic coding tool Anthropic launched in 2025 that lets Claude interact directly with a codebase. It contained Anthropic's own version of an agent harness, the machinery that developers using the Claude API alone had to build for themselves. That harness included the loop, tool execution, subagents, context management, and rich capabilities that made Claude Code an effective agent. The loop is the cycle of asking the model what to do, running the tool, feeding the result back and repeating. According to Anthropic's Applied AI team, developers wanted similar harness machinery for their own agents across various domains.